**Questions and answers: preparing for a worker-classification intake**

These answers describe the worker-classification skill in Anthropic's employment-legal plugin (claude-for-legal repository), which classifies a proposed worker engagement before it begins.

**What does the skill ask about control over the worker?**
It asks who sets hours and schedule, whether the work happens at the company's office, the worker's location or either, and whether the worker will supervise company employees. It also separates directing how work is done (methods, process, sequence) from specifying only the end result.

**Which financial details come up?**
The economics questions cover pay by the hour, by the day or as a fixed project fee, and who supplies equipment, tools or software. They ask whether the engagement is exclusive, whether the worker can profit beyond the fee or lose money, and whether the worker has an LLC, S-corp or sole proprietorship.

**Which structures can be proposed?**
Three are named: direct contractor, staffing agency temp, and vendor/SOW, which is company-to-company. For an agency temp, the skill asks who pays the worker and who controls day-to-day work. It further asks about a written contract, the approximate duration, and whether the person will work beside employees doing similar work.

**Why does it ask what the classification is for?**
According to the skill, federal payroll tax, FLSA wage/hour, state wage/hour, unemployment insurance, workers' compensation and benefits eligibility are often governed by different tests, and the answers can diverge. Claude is therefore told to run every purpose on its own track.

**Are exceptions to the tests considered?**
Yes. During research Claude is to identify carve-outs that may apply. The skill's examples are B2B (business-to-business contracting relationship), professional services, construction and referral-agency exceptions.